The code `"workflow_run_open"` appears at `error.details.error_code` in a 400 response from Claude Managed Agents (beta). It answers a request to archive a thread whose dynamic workflow run hasn't ended yet. One case escapes the error: a thread that the server has already archived. Such requests are unnecessary anyway, because the server archives every thread of a run itself, at the run's end or before it. That can happen right after the thread returns its result or once the run has no further use for it. After archiving, the thread's status reads `terminated`.